Opening a CRM report with a list of everything logged reads as noise and teaches the business owner to skip it. For that reason "Needs you" comes first, and "Logged automatically", "Proposed field updates" and "No next step set" come after it in that order, for when the owner wants to check. This is the layout of the standing-run report, delivered after each scheduled sweep by the crm-autopilot skill in Anthropic's small-business plugin.